**How to switch modes mid-conversation in the Claude API**

A mid-conversation system message is an entry with `role: "system"` that an application appends to `messages[]`. It carries an operator instruction that turns up after the conversation has begun. These steps use one to turn on a terse mode.

1. **Confirm the model.** The feature works with no beta header on Claude Opus 5, Claude Opus 5.6, Claude Opus 5.5, Claude Opus 4.8, Claude Fable 5, Claude Fable 5.1, Claude Fable 5.2, Claude Mythos 5, Claude Mythos 5.1, Claude Mythos 5.2, Claude Sonnet 5.6, Claude Sonnet 5.5 and Claude Haiku 5.5. Check the platform's support as well.

2. **Leave the top-level `system` parameter byte-identical.** It keeps its `cache_control` breakpoint, the marker that tells prompt caching where a cacheable prefix ends.

3. **Append the instruction after the history.**

```json
"system": [{"type": "text", "text": "<stable core>", "cache_control": {"type": "ephemeral"}}],
"messages": [
  ...history,
  {"role": "user", "content": "..."},
  {"role": "system", "content": "Terse mode enabled - keep responses under 40 words."}
]
```

4. **Check what comes before it.** The preceding entry has to be a `role: "user"` message, or an `assistant` message that ends in server-tool use.

5. **Check what comes after it.** The system message either closes the `messages` array, as above, or has an `assistant` turn directly behind it.

6. **Keep it out of the first slot and keep it textual.** A system message is not allowed at `messages[0]`, because the opening prompt belongs in top-level `system`. Its content can only be text.